**Q: We call `client.Beta.Files` from C#, and I always assumed the beta namespace pins `files-api-2025-04-14` for us. After upgrading, our responses look like the non-beta ones. Is that a bug?**

No, that change was intentional. In version 12.44.0 (2026-08-27) of the Anthropic C# SDK, the beta services `client.Beta.Files` and `client.Beta.Skills` stopped sending the dated beta headers `files-api-2025-04-14` and `skills-2025-10-02`. From that release they returned the same shapes as the generally available `client.Files` and `client.Skills`, with `Beta`-prefixed model type names under `Anthropic.Models.Beta`.

Raw HTTP is the exception. A request made outside the SDK that still sends one of those two headers keeps receiving the beta shapes, so a hand-written HTTP call and an SDK call can return differently shaped responses.